Markup like `\( \)`, `$` or `\frac{}{}` shows up in math answers because Claude's latest models default to LaTeX for equations, mathematical expressions and technical explanations. If you prefer plain text, say so in the prompt: rule out LaTeX, MathJax and similar notation, and ask for standard text characters. Division is then written with "/", multiplication with "*", and exponents with "^".